Giving Claude the use of tools that an outside company hosts remotely over the MCP protocol takes two things on Claude Platform: a server the developer trusts and an API to reach it. The first is the developer's own judgment, since untrusted servers should not be connected at all. The second is supplied by Anthropic, and it is called the MCP connector API. The company-hosted server on the other end is known as a remote MCP server.